**What each firewall rule enables for on-device Microsoft 365 access**

PDF renditions of Word and PowerPoint files need `*.svc.ms`, and downloading OneDrive or SharePoint files needs the tenant's own hosts for those services. Graph data calls go to `graph.microsoft.com`, while signing in to Entra goes to `login.microsoftonline.com`; on GCC High and DoD, `login.microsoftonline.us` and `graph.microsoft.us` (or `dod-graph.microsoft.us` for `us-gov-dod`) take their place. Each user device must reach these over outbound HTTPS, on top of the base egress hosts, because the requests originate there. They are the network requirements of the local Microsoft 365 connector in Claude Desktop on 3P.